**A note to the teammate taking over our Claude Fable 5.1 agent**

Hi Tomas,

Your first ticket says the agent "stopped talking." Here is the background and the order in which I'd work through it.

During long tool-calling turns, Claude Fable 5.1 by default gives the user fewer updates than Claude Fable 5 did. Higher effort and longer tool chains make the difference more pronounced. Users notice either minutes with no text or a final message about the last step alone, with nothing on the task as a whole.

Begin with the client, before touching any prompt. The model's short notes between tool calls come back as progress-update `thinking` blocks. If we never set `thinking.display`, it defaults to `"omitted"`, and those blocks are empty. The model might be writing updates that our users never receive.

Next, read the system prompt and look for anything that discourages narration. Some earlier models reported often while working, so people wrote lines such as "hold all findings for the final response." Take those out before you add a word.

If human-in-the-loop sessions such as pair programming still feel too quiet, add one short system prompt line that says when to write to the user and what each update should hold. This one covers the start, the middle, and the end:

```text
Before you start, say in a line what you're about to do; brief updates while you work help the user follow along. Close with a short recap that stands on its own — what you found, what you did, and what's next — so a reader who only sees the last message has the full picture.
```

Good luck,
Ines